`--token-version` has no default, and both the Helm chart and the Compose example start it at `1`. It belongs to `setup init`, the command that provisions MCP tunnels on Claude Platform (research preview). The string exists to detect change: re-running the command with a new value triggers rotation of the tunnel token.

```bash
setup init --api-url <claude-api-base-url> --output dir:/path --token-version 1
# later, rotate the token
setup init --api-url <claude-api-base-url> --output dir:/path --token-version 2
```